Terraform work at a small agency is scattered across many client folders with no common name. The consultant who maintains the agency's Claude Code plugin notices that the one reliable clue is that Claude ends up running the tool itself.

The `cli` relevance signal captures that clue. It is an array of command names that Claude Code matches exactly against shell commands Claude has run in the current session. In the plugin's `marketplace.json` entry she writes:

```json
"relevance": {
  "signals": {
    "cli": ["terraform"]
  }
}
```

Because the match is exact, each command name needs its own entry, up to 10 entries of 64 characters each. Compound commands contribute only their leading command, so `cd infra && terraform plan` records `cd` and does not match `terraform`. The marketplace must be allowlisted in managed settings before terminal users see the suggestion.